**Q: Am I right that in Docketly's "deliveries-as-code" system, an agent writes to the production database only after a person has signed off?**

Yes. The loop at Docketly, ABC Legal's sister company, uses four agents to tune delivery routing rules stored as YAML files. One agent posts a weekly verdict to Slack. The Harvester turns people's reactions into labels. The Tuner opens a pull request on the YAML. A fourth agent pushes the merged config to the production database, and it executes only what a human has already reviewed and approved. That review is the only manual step in the loop. In practice, an emoji reaction flagging a mis-routed delivery can become a merged change to that delivery's routing rules within the week.